Out of habit, a research nurse helping with a draft trial protocol has added temperature, pulse, respirations and blood pressure to every visit. A colleague asks whether the study needs all four.

The question matches the guidance in Section 8.2, Safety and Other Assessments, of the clinical trial protocol template in the anthropics/healthcare clinical-trial-protocol skill. For vital signs it says, "Carefully consider which vital signs (if any) should be measured to ensure that only essential data are collected." The nurse therefore keeps the measurements that the study needs and adds any specific instructions on how they are collected and interpreted.

The neighboring item covers physical examination, with examples such as height and weight, organ systems, motor or vision assessment, or other functional abilities. If appropriate, the writer discusses what constitutes a targeted physical examination.